**Q: I typed `/docs` in Claude Code hoping to get Claude Docs. Which slash command starts it?**

No command starts it. Claude Docs, the claude.ai tool for documents that other people read and edit, reaches Claude Code as a claude.ai connector, meaning a connected tool that comes from your claude.ai account. To check whether your session has it, run this at the Claude Code prompt:

```text
/mcp
```

When the connector is connected, the list includes an entry named `claude.ai Claude Docs`. After that you ask in plain language, for example "write this plan up as a doc for the team", and Claude uses the connector to draft the document.